The Astravue App for Claude displays interactive views of tasks and projects inline, within the conversation itself. Its Claude marketplace listing puts it this way: "Interactive task and project views open inline for review before you act." The user can therefore look over Astravue tasks or projects first and take action afterward.